**What repeats between updates, and what closes the series**

Only the job ID is carried over from one report to the next while an async tool call on the Claude API streams output to Claude. The rest of each report is new output plus a statement that the work is still running. Once everything has been delivered this way, a brief line ends the call:

```text
Job 12 has finished.
```

Leaving `content` out of the `completed` result is allowed, though it might lead Claude to call `wait` expecting further output. The reports are progress updates, and the brief line is the final result.